A procurement lawyer at a university press approved an AI translation vendor in a Slack thread. The next weekly check of the AI policy never mentioned it, and she wants to know why.

That check is the sweep mode of the policy-monitor skill in the `ai-governance-legal` plugin (anthropics/claude-for-legal). The sweep reads only structured outputs saved to the configured folder. It doesn't read email, Slack or informal decisions. It also doesn't enforce that outputs are saved, so AIAs (AI Impact Assessments) and triage results that aren't saved to that folder won't be found.

Direct query mode works without saved outputs. She can run `/ai-governance-legal:policy-monitor` with a description of the translation practice as its argument, and the skill checks it against the current AI policy and use case registry.